**Resources and Return Types in FastMCP**

FastMCP is the high-level framework in the official MCP Python SDK for building MCP (Model Context Protocol) servers. The Python guide in Anthropic's mcp-builder skill, kept in the anthropics/skills repository, describes two ways a FastMCP server can offer something to a client: tools and resources.

A resource is data addressed by a URI. It is registered with the `@mcp.resource` decorator, whose argument is a URI template, meaning an address with a variable part in braces. That variable becomes a parameter of the decorated function:

```python
@mcp.resource("file://documents/{name}")
async def get_document(name: str) -> str:
    document_path = f"./docs/{name}"
    with open(document_path, "r") as f:
        return f.read()
```

Here `{name}` in the template arrives as the argument `name`. The guide considers resources useful for static or semi-static data that needs only simple parameters. It assigns complex operations that involve validation and business logic to tools.

A resource function may also accept FastMCP's `Context` object alongside the template variable. The guide's second example exposes configuration values as JSON strings:

```python
@mcp.resource("config://settings/{key}")
async def get_setting(key: str, ctx: Context) -> str:
    settings = await load_settings()
    return json.dumps(settings.get(key, {}))
```

Both of these resources return strings, but the guide states that FastMCP supports return types beyond strings, and it shows two of them on tools. When a tool's return type is a `TypedDict`, FastMCP handles the serialization. When it is a Pydantic `BaseModel`, which the guide presents as the option for complex validation, the schema is generated automatically.